**Q: We run self-hosted Claude Managed Agents, and our ticketing MCP server sits behind OAuth. Do I really have to mint a token myself and hand it to every agent?**

No. Workload authorization grants (WAG) cover this case. They belong to the agent identity features of self-hosted Claude Managed Agents and are currently in beta. Once grants are configured, your self-hosted server obtains an OAuth access token for each agent by itself, so a token supplied by you is no longer needed. The feature exists so that agents can call MCP servers that an authorization server protects, like the one in front of your ticketing tools.